**Our agent only uses the bash tool and never declares `wait`. I assumed `status` is off limits for us entirely. Is it?**

Only `running` is out of reach, because bash is an Anthropic-schema client tool and its calls can't be async. The two ending values are available. On the Claude API, the first result of any tool that your application runs, custom or not, can carry `"status": "completed"` (the call has ended) or `"status": "failed"` (it ended with an error). Such a call doesn't need the wait tool in `tools`.

A bash command that fails could be reported like this:

```json
{
  "type": "tool_result",
  "tool_use_id": "toolu_01",
  "content": "make: no rule to make target 'dist'",
  "status": "failed"
}
```

Leave `is_error` off any block that has `status`, and give a `failed` result non-empty text.